**Q: I'm setting up Claude Code for the first time. Where do settings get saved, and is there an official starter file I should copy as is?**

Claude Code settings are saved in three places, and Anthropic publishes one example file for each:

- `~/.claude/settings.json` holds a single developer's own settings.
- `.claude/settings.json` holds a team's settings and is committed to the repository.
- `managed-settings.json` holds an organization's settings.

Don't treat any of the three examples as a recommended baseline. Each one is a plausible file for that kind of reader, meant to show the shape of the JSON. The intended use is to copy the example that matches your situation, keep the keys you want, delete the rest, and change the values to suit you.